**`prepaid_auto_recharge_disabled` and `prepaid_auto_recharge_updated`**

`prepaid_auto_recharge_disabled` and `prepaid_auto_recharge_updated` are two activity types returned by the Claude Compliance API endpoint `GET /v1/compliance/activities`. Both concern auto-recharge for an API prepaid organization. The first records that auto-recharge was disabled for such an organization, and the second records that its auto-recharge settings were updated. Their response objects are named `PrepaidAutoRechargeDisabled` and `PrepaidAutoRechargeUpdated`.